**Connecting Claude to servers that a company already hosts**

A logistics firm hosts MCP servers for its shipment tracker and its fleet schedule. Amara, a backend engineer there, wants a single Claude request to use the tracker, limited to one of its tools.

The `mcp_servers` parameter of the beta Messages API lists the MCP servers to use in a request, up to 20 of them. Every entry needs `type: "url"`, a `name` and a `url`. An entry can also carry an `authorization_token` and a `tool_configuration`, which holds `allowed_tools` (an array of strings) and `enabled` (a boolean).

```json
{
  "mcp_servers": [
    {
      "type": "url",
      "name": "shipments",
      "url": "https://mcp.example.com/shipments",
      "authorization_token": "<token>",
      "tool_configuration": {
        "enabled": true,
        "allowed_tools": ["track_shipment"]
      }
    }
  ]
}
```

To include the fleet schedule, Amara adds a second entry to the same array.